**`headers()` on `AnthropicServiceException`**

`headers()` gives access to the headers of an error response from the Claude API. It is called on `AnthropicServiceException`, the class that each Anthropic Java SDK exception for an error response extends. On the result, `values(...)` takes a header name and returns that header's values as a list, as in `e.headers().values("retry-after")`.

```java
try {
    Message message = client.messages().create(params);
} catch (AnthropicServiceException e) {
    System.out.println(e.headers().values("retry-after"));
}
```

In this snippet `client` is an `AnthropicClient` and `params` is a `MessageCreateParams`.